The ARAG Spain connector for Claude (ARAG Spain Insurance Products) accepts questions asked naturally about unpaid rent, legal disputes, damage caused by tenants and other concerns related to renting out a home. In response it can explain the protection available, ask the minimum questions needed to check initial suitability, and let users review their answers. It can also request an indicative annual price based on the rental and property details that the user provides.